An accountant testing a bookkeeping assistant sees a low score and opens the failures. The expected answer was `4` and the model wrote `4.0`; another time it wrote the right total inside a full sentence.

The eval-audit-and-sweep skill, from Anthropic's "Picking the Right Model" workshop, warns in its audit checklist that exact-match and substring graders can reject correct answers over surface details. It lists whitespace, casing, boolean or numeric formatting (`4` vs `4.0`, `96.12` vs `96.124991…`), markdown fences, units, thousands separators and a sentence wrapped around the answer. The checklist states that re-audits of public benchmarks have shifted reported accuracies by tens of points once grading rigidity was relaxed. Its recommendation is to normalise both the prediction and the expected value before comparing, or to accept any of a small set of equivalent forms.